**`Couldn't start the background service` and `nothing on stderr` in Claude Code**

`Couldn't start the background service` is the opening text Claude Code uses when you open a session from agent view and the background service, which hosts background sessions, exits before accepting connections. The reason that follows it is the same one that elsewhere appears inside `Couldn't reach the background service (...)`: `background service exited before it became reachable`. The phrase `nothing on stderr` stands in for the service's error line whenever the service exited without printing anything.